While tracing a mismatch, a junior accountant named Lucía finds labels like `matic`, `xdai` and `era` in DeBank output and cannot tell which networks in TRES Finance they refer to.

The tres-asset-balance-validation skill, in the TRES Finance plugin for Claude Code, translates DeBank's `chain` values into TRES platforms so that balances can be matched chain by chain. Its mapping is:

| DeBank `chain` | TRES platform |
|---|---|
| `eth` | ETHEREUM |
| `arb` | ARBITRUM |
| `op` | OPTIMISM |
| `matic` | POLYGON |
| `base` | BASE |
| `bsc` | BNB (Binance) |
| `avax` | AVALANCHE |
| `ftm` | FANTOM |
| `xdai` | GNOSIS |
| `era` | ZKSYNC |
| `celo` | CELO |
| `linea` | LINEA |
| `scrl` | SCROLL |
| `mnt` | MOONBEAM |

Lucía's three labels resolve to POLYGON, GNOSIS and ZKSYNC.